Raising or lowering how many seats an organization holds in Claude for government applies right away once the change is saved. The tenant administrator finds the organization's name, types new values in the number fields beneath it, and clicks the **Save** that belongs to that organization. All of this happens on the Seats page of the tenant admin portal.